# Design Note: Splitting a Vendor-Research Agent on the Claude API

**Problem.** Our agent compares four vendors. It researches them one after another in a single conversation, so the total wait is the four research times added together.

**Proposal.** The research on one vendor doesn't depend on the others. We will run each as a subagent: a separate Claude API request with a context of its own that hands back only its finding. The four run concurrently, and the main agent writes the comparison. The research then lasts as long as the slowest vendor.

**Model and effort.** The subagents need not inherit the main agent's model or effort setting. That is a separate choice, and it should fit the subtask. We will judge each candidate setting by the seconds, quality and cost of the finished comparison. A subagent's own numbers don't decide the question.

**Cost.** This design may be more expensive than the present one. Every subagent reads its own context. The four requests also go out at the same moment, and simultaneous requests don't share a prompt cache. Our cost limit covers the main agent and the subagents together, so the estimate must total all of them.

**Alternative considered.** Programmatic tool calling lets Claude write a single script that makes a run of tool calls, with no further sampling of the model until the script ends. It suits calls that need no reasoning in between. In our research step, each search is chosen after reading the previous result, and that pattern gains little from the feature. It also has a fixed overhead, which leaves little benefit for a handful of small calls. We would reconsider it for a later step that fetches many known pages per vendor.